# How to add models without typing IDs in Claude Desktop on 3P

In Claude Desktop on third-party (3P), the `inferenceModels` list decides which models users see in the picker, and each entry needs the provider's exact ID, such as `claude-sonnet-5` on Google Cloud's Agent Platform or `us.anthropic.claude-sonnet-5` on Amazon Bedrock. Model discovery can supply these IDs for you.

**Requirements:** Claude Desktop 20.10192.0 or later, and a provider and credential kind that support model discovery.

## Steps

1. Open the in-app configuration window.
2. Click **Test model discovery**.
3. Open the **Choose a model** menu under the model list.
4. Add the models that the test found.

## When the menu is filled before the test

From Claude Desktop 20.12914.0, **Choose a model** shows Claude models by name even if you haven't run the test. Three environments are excluded: Amazon Bedrock Mantle, AWS GovCloud Regions, and a single region of Google Cloud's Agent Platform.

## Provider-specific checks

- **A gateway with its own model names:** run the test and add what it found, instead of the Claude models that the menu lists by name.
- **Microsoft Foundry:** the test doesn't exist there. If your deployments have their own names, type those names in.
- **Amazon Bedrock outside the US:** look for the **(global)** mark. Such a model has an ID that starts with `global.`, which lets AWS process its requests in any Region. If you want requests to stay in your geography, enter an ID with that geography's prefix, for example `eu.`.